"It says our organization disabled this, but I never did," an engineering manager writes after a developer reports that `/fast` in Claude Code shows `Fast mode has been disabled by your organization`. The organization does have fast mode enabled. The developer reaches Claude through the company's LLM gateway and authenticates only with `ANTHROPIC_AUTH_TOKEN`.

That variable carries a bearer token, and Claude Code's fast mode availability check needs either a claude.ai login or an API key. With nothing but a bearer token, Claude Code never sends the check and treats fast mode as disabled, so the message doesn't reflect the organization's real setting.

The developer fixes it with this variable:

```bash
export CLAUDE_CODE_SKIP_FAST_MODE_ORG_CHECK=1
```